`content` can be an empty array in a 200 response to a Claude API on-demand compaction request (beta `compact-2026-09-04`). A summary exists only when the summarization call ends normally, with text and no tool call. Read `stop_reason` before looking for the `compaction` block; whenever no summary arrives, the conversation can continue and be compacted later. In Python:

```python
summary = client.beta.messages.create(
    model="claude-opus-5-6",
    max_tokens=16000,
    betas=["compact-2026-09-04"],
    messages=history,
    compaction={"type": "summarize"},
)
if summary.stop_reason == "compaction":
    history = [{"role": "assistant", "content": summary.content}]
```